The experimental advisor in Claude Code lets a second model give input on a task. When Anthropic announced in its December 21, 2026 changelog entry that the advisor would turn off, it gave a reason tied to model progress. According to Anthropic, models have become much more capable since the advisor was introduced, so most tasks no longer need a second model's input.